**Some project IDs start with `chan_` and others with `claude_proj_`. Aren't Claude projects all just folders of chats?**

That describes only classic projects, which bundle chats. In Claude's new projects experience, a project is one ongoing conversation in which Claude coordinates related work and starts a thread for each task. The prefix tells you which kind you have, and the Claude Enterprise Analytics API reports each kind at its own endpoint:

| Kind | Endpoint | ID prefix |
| --- | --- | --- |
| New projects experience | `/v1/organizations/analytics/projects` | `chan_` |
| Classic | `/v1/organizations/analytics/apps/chat/projects` | `claude_proj_` |

The classic endpoint reports classic projects only, so `chan_` projects won't turn up there.